# Troubleshooting 400 errors from the Claude Enterprise Admin API spend endpoints

The Claude Enterprise Admin API, in public beta, manages spend limits (caps on a member's usage credit spending) and members' requests to raise them. Match the error message to an entry below.

**"this endpoint is not supported for this organization type"**
The organization is not on an Enterprise plan. Both the spend limit endpoints and the increase request endpoints return this 400.

**"overage billing is not enabled for this organization"**
Usage credit billing is off. The Primary Owner can enable usage credits under Billing settings in Claude.

**"scope.type: not yet supported"**
`POST /v1/organizations/spend_limits` received a scope other than `"user"`. Defaults for a seat tier, a group or the whole organization are configured in claude.ai settings.

**"scope.user_id: malformed" or "scope.user_id: not a member of this organization"**
The same POST requires a `scope` shaped as `{ "type": "user", "user_id": "user_..." }` alongside the required `amount`. The first message points to a badly formed ID, and the second to an ID that belongs to no member of the organization.

**"period: not yet supported"**
Only `"monthly"` is accepted. The field is optional and `"monthly"` is its default, so omitting it also clears the error.

**"page cursor does not match current query parameters"**
While paging through `GET /v1/organizations/spend_limit_increase_requests`, the `status[]` or `actor_ids[]` values differ from those that the cursor belongs to. Send the same filters with every page.

**"page cursor was issued by a different API version; restart pagination"**
The cursor passed to that list endpoint came from another API version. Discard it and request the first page again.